The Contract Reasoning skill of Anthropic's Claude for Healthcare plugin works on a corpus folder under `corpora/` in a project directory. Accepted files are .pdf, .docx, .xlsx, .pptx, .txt, .md and .html.

```bash
mkdir -p corpora/mycontracts
cp your-contracts/* corpora/mycontracts/
```

The user then starts Claude Code from that same directory and asks a question with `/contracts`:

```
/contracts which of these have an evergreen renewal clause?
```

On first use, the skill reads the contracts in.